**Two valid replies from a hill-climbing analyzer, compared**

When a Claude-powered app is tuned against a fixed eval, an analyzer subagent reads train-split results and answers one request per round. Its prompt includes the approximate noise floor on the target metric, written ±X, which marks the effect size the eval cannot distinguish from chance. Two kinds of reply are correct. The figures are illustrative, with a floor of ±3 points.

**Reply A: a diff**

> The behavior that most often costs `accuracy` is answering before reading the attachment. It appears in 14 train cases and loses about 9 points across them. The unified diff follows.

The analyzer first counted the affected cases and totaled their loss, because a fix cannot regain more than that. Nine points clears the floor, so it delivered one concrete change as a unified diff. That diff may edit several parts of the artifact, provided every hunk targets the attachment behavior.

**Reply B: no diff**

> The costliest behavior appears in 3 train cases and loses about 2 points. A complete fix would sit inside ±3, so I am not proposing a change.

The same sizing produced the opposite result, and reporting it is the requested output.

**What follows Reply B**

If no individual behavior loses enough to clear the floor, the loop has stalled. Enlarging the patch so that it seems measurable is not the remedy. The failures are categorized right away, and the round's status message offers the user more reps or more cases.